An operations director at a health system hears from several departments that they each keep their own code references, and he wonders which teams would benefit from one shared tool in Claude. The ICD-10 connector is intended for six groups. Medical coders and health information management professionals search and validate codes. Revenue cycle management teams and billing specialists check codes before claim submission. Clinical Documentation Improvement (CDI) specialists identify incomplete or non-specific codes. Healthcare IT and EHR integration teams build code validation logic and coding reference tools. Medical auditors and compliance officers audit coded records for accuracy and specificity. Healthcare data analysts and population health teams analyze disease prevalence and treatment patterns. On Team and Enterprise plans, an Organization Owner adds ICD-10 Codes for the team under Organization settings > Connectors.